In her first week with AI, a microbiologist asked it to take raw plate readings all the way to a finished results section in one request. What came back was long, and she could not tell which parts were right.

The 5-minute lesson "Break a workflow down into steps," lesson 16 of the Claude Academy course AI Fluency for Scientists (beta), speaks to this. It advises people who are getting started with AI to focus on small, well-defined steps, then build up to more ambitious goals as their skills develop. It also points out that a single step is easier to quality-check than a long and complex workflow.

For her, that means requesting one piece, such as cleaning the readings, checking it, and only then moving on to the next piece.